**Python streams and tool runners: parse errors that leave nothing to answer**

The Python stream and the Python and TypeScript beta tool runners in the Claude SDKs can raise a JSON parse error before a `tool_use` block has completed. This happens with `eager_input_streaming`, where tool input reaches the client unvalidated. An error `tool_result` must name the call it answers through `tool_use_id`, and in this situation no such ID is available. The client's recourse is to re-issue the request, keeping the number of retries capped.